Six Claude Sonnet model IDs are retired on the Claude API and the platforms sharing its schedule:

| Model | Full ID | Retired |
|---|---|---|
| Sonnet 4.5 | `claude-sonnet-4-5-20250929` | Nov 30, 2026 |
| Sonnet 4 | `claude-sonnet-4-20250514` | Jun 15, 2026 |
| Sonnet 3.7 | `claude-3-7-sonnet-20250219` | Feb 19, 2026 |
| Sonnet 3.5 | `claude-3-5-sonnet-20241022` | Oct 28, 2025 |
| Sonnet 3.5 | `claude-3-5-sonnet-20240620` | Oct 28, 2025 |
| Sonnet 3 | `claude-3-sonnet-20240229` | Jul 21, 2025 |

Amazon Bedrock and Google-managed Google Cloud keep separate schedules, and Bedrock's `bedrock-runtime` still serves Sonnet 4.5.